The check `response.stop_reason in ("end_turn", "refusal") or not tool_uses` is the exit test of a manual streaming tool loop on the Claude API in Python. It breaks out with nothing executed in three cases: the turn ended with `end_turn`, it was a refusal, or `response.content` held no `tool_use` blocks. Refusals exit even when a `tool_use` block is present, because a refusal can cut that block off partway through its input.

```python
tool_uses = [b for b in response.content if b.type == "tool_use"]
if response.stop_reason in ("end_turn", "refusal") or not tool_uses:
    break
```